# Briefing: What the `/imessage:access` Skill Controls

In the Claude Code iMessage plugin, the `/imessage:access` skill manages both who can reach the assistant and how replies are delivered. Run alone, it reports four things: the policy, the allowlist, pending pairings and enabled groups.

**Individual senders.** `allow` puts a handle (a phone number or Apple ID email) on the allowlist, and `remove` takes it off.

```
/imessage:access allow +15551234567
/imessage:access remove +15551234567
```

**Pairing codes.** Under the `pairing` policy, `pair` approves a pending code and `deny` discards one. That policy sends a code to every contact who texts the Mac, which is why the plugin's ACCESS.md recommends it only when very few people have the number.

```
/imessage:access pair a4f91c
/imessage:access deny a4f91c
```

**Group triggers.** `group add`, which enables a group chat, accepts two flags. With `--no-mention` all of the group's messages are processed, and with `--allow addr1,addr2` only the named members can trigger the assistant.

**Configuration keys.** `/imessage:access set <key> <value>` accepts `textChunkLimit`, `chunkMode` and `mentionPatterns`.

```
/imessage:access set textChunkLimit 5000
```

`textChunkLimit` is the threshold at which text is split, 10000 by default. Splitting serves readability, as iMessage sets no length cap. For `chunkMode`, `newline` favors paragraph boundaries and `length` makes the cut exactly at the limit.

**Absent settings.** This channel offers neither `ackReaction` nor `replyToMode`. It sends through AppleScript, which can send messages but cannot tapback, edit or thread-reply, since those actions require private API.